**How to manage Zoom meeting registrants through the REST API**

Participant management is one of the tasks in the "Meeting Automation" guide, which belongs to the partner-built Zoom plugin for Claude in Anthropic's knowledge-work-plugins repository on GitHub. The same guide covers creating meetings, updating settings and deleting meetings through the Zoom REST API, all without manual intervention. A registrant is a person signed up for a meeting, and three calls handle registrants.

**1. Add a registrant.** Send a `POST` to `https://api.zoom.us/v2/meetings/{meetingId}/registrants` with `email`, `first_name` and `last_name`. The guide's example also includes `custom_questions`, an array of objects that each have a `title` and a `value`. The response contains a `join_url` for that registrant.

```javascript
{
  email: registrant.email,
  first_name: registrant.firstName,
  last_name: registrant.lastName,
  custom_questions: [
    { title: 'Company', value: registrant.company },
    { title: 'Role', value: registrant.role }
  ]
}
```

**2. List registrants by status.** Send a `GET` to `https://api.zoom.us/v2/meetings/{meetingId}/registrants?status={status}`, using `pending`, `approved` or `denied` as the status. Read the results from the `registrants` field of the response.

**3. Change a registrant's status.** Send a `PUT` to `https://api.zoom.us/v2/meetings/{meetingId}/registrants/status`. The body names an `action`, which is `approve`, `deny` or `cancel`, and a `registrants` array that identifies the people affected.

```javascript
await axios.put(
  `https://api.zoom.us/v2/meetings/${meetingId}/registrants/status`,
  {
    action: action,
    registrants: [{ id: registrantId }]
  },
  { headers: { 'Authorization': `Bearer ${accessToken}` }}
);
```

The words in steps 2 and 3 are similar but distinct. The list filter uses `approved` and `denied`, whereas the status change uses `approve` and `deny`.